**Q: So if I understand it, the "benefits outweigh costs" line in the Claude for Financial Advisors rebalance memo is left for me unless I've already explained my reasoning in the chat?**

That's correct. The Rebalance Rationale Memo template in Anthropic's Claude for Financial Advisors plugin ends its Tax & Cost Considerations part with this line:

```
- Why benefits outweigh costs: [only as the advisor stated it in this conversation — otherwise "— advisor to complete"]
```

The explanation is filled in only as the advisor stated it in the conversation. When you have said why the rebalance is worth its costs, your reasoning is what the memo records. When you haven't, the template has Claude write "— advisor to complete".